Claude Sonnet 3.7, like any Sonnet model released before Claude Sonnet 4, is migrated to Claude Sonnet 5.6 with the steps written for Claude Sonnet 4. Those steps apply to code that calls the Messages API. Claude Managed Agents is handled separately, with its own procedure for moving an agent to a new model.